Lena, an office administrator, onboarded months ago by clicking a banner on her screen. Her responsibilities have since moved from scheduling to recruiting, and she wants to go through those setup questions again without hunting for that banner.

The banner was Set up Cowork, which new users of Claude Cowork see. It launches the same flow as the `/setup-claude` skill, so she doesn't need the banner at all. The skill works anytime someone wants to revisit setup. Lena starts a new conversation, types `/setup-claude`, and presses enter. Claude walks her through picking a role, installing a plugin matched to that role (a bundle of skills, connectors, and slash commands), and connecting the tools the plugin uses. A newly arrived coworker could reach the identical steps through the banner.